Where does a Claude API request go when the customer behind it doesn't have Enterprise Frontier Safeguards (EFS)? A platform offering EFS on Claude Platform asks one more question: does this customer get zero data retention (ZDR) in place of EFS? If so, the request is sent through the workspace for ZDR traffic. If the customer has neither program, the right destination is the workspace without EFS.